Kwame, a data engineer, attached a screenshot to a message while working through Claude Desktop on his team's Linux analysis box. Now he is tidying that account and wonders where the image and the conversation record ended up.

In a Claude Desktop SSH session, Claude Code runs on the remote machine and uses the home directory of the user that Desktop logs in as. On Linux or macOS, message attachments are stored in `~/.claude/uploads/`. Claude Code's own data, session transcripts for example, lives in `~/.claude/` and `~/.claude.json`.

Kwame shouldn't treat those paths as a complete inventory. Claude Code and any programs that it starts can write to other places too, and `~/.ccd/t/` is one example, used for temporary files.